**Q: Do I need to be an admin to change whether Claude Tag jumps in without being tagged?**

Not by default. The setting you want is called Respond automatically, and it controls whether Claude replies without being tagged. It lives on the channel's settings page alongside the channel instructions, and you reach that page through the Configure link under any Claude reply. By default, anyone in the channel who is a member of your Claude organization can edit both the instructions and Respond automatically. An admin can change this by making the page read-only for members. When that is the case, take your request to whoever manages Claude Tag for the channel.